X11 is the display system in the sandbox for Claude's computer use tool (`computer_toolset_20260801`), and Xvfb provides it as a virtual display server. On top of that display runs a lightweight Linux desktop, with Mutter as its window manager and Tint2 as its panel. The stack renders a consistent graphical interface, which reaches Claude as screenshots and which Claude controls by requesting mouse and keyboard actions that the developer's application carries out.